To work with scientific databases now that Claude Science has moved into Claude, you rely on skills and connectors, and these come in the Claude Science plugins. People who used the closed Claude Science desktop app had database access in another form, as featured connectors that were already switched on by default.